Saving a note in a note-taking app triggers a request for a short title, and users have noticed the title appearing late. The developer had given Claude a small custom tool that tidies the title's capitalization before the final reply.

Every tool call on the Claude API is at least one extra round trip. For a client tool, one that the application runs itself, Claude first responds with `stop_reason: "tool_use"`, the app runs the tool, and a second request carries the `tool_result` back before Claude can continue. When the response is trivial, that latency dominates, and for lightweight tasks the overhead can exceed the work.

A five-word title is such a task. Removing the tool lets one request return the title as text. Tools remain the right choice where Claude needs something that text alone can't supply, such as fresh data or an action with side effects.